A Rust Model Context Protocol (MCP) client built on the rmcp crate reports rmcp's own crate name and version unless it supplies its own identity. The tutorial's Rust client (2026-07-28) avoids that by announcing itself as `mcp-client-rust` through a `ClientConfig`. The server it talks to runs as a child process: the first command-line value is the program and the remaining values are its arguments. Both steps happen in `MCPClient::connect_to_server`, which fails with "Client is already connected to a server" if a session exists.

```rust
let config = ClientConfig::new(
    ClientCapabilities::default(),
    Implementation::new("mcp-client-rust", "1.0.0"),
);
```